`ZoomMtg.join()` runs inside the `success` callback of `ZoomMtg.init()` in the Pattern 3 frontend example of the partner-built Zoom plugin (anthropics/knowledge-work-plugins). It receives `signature`, `sdkKey`, `meetingNumber`, `passWord` with a capital W, and `userName`. Its own `success` callback calls `subscribeToMeetingEvents()`, the function that registers the in-meeting event listeners. The `credentials` object comes from the backend.

```javascript
ZoomMtg.join({
  signature: credentials.signature,
  sdkKey: credentials.sdkKey,
  meetingNumber: credentials.meetingNumber,
  passWord: credentials.password,
  userName: userName,
  success: () => {
    subscribeToMeetingEvents();
  },
  error: (err) => {
    console.error('Join error:', err);
  }
});
```